ID prefixes in the Claude Tag API (beta, Claude Enterprise organizations only) show what kind of object an ID refers to:

| Prefix | Object |
|---|---|
| `capp_` | Bundle, a named set of access for Claude |
| `btgt_` | Bundle target, one attachment of a Bundle |
| `slch_` | Slack channel |
| `slws_` | Slack workspace |

The `slch_` ID of a channel differs from the ID that Slack itself uses for that channel.